**Getting real client IPs when the Claude apps gateway sits behind a frontend**

Per-IP rate limiting and audit in the Claude apps gateway depend on the real client IP, which a frontend conveys in `X-Forwarded-For`. That header is safe to believe only when its last entry wasn't written by a developer. Frontends that append each incoming connection's address meet this test, and those that relay the header as developers sent it fail it. Addresses and ranges developers connect from must stay off the list. Qualifying frontends are named, by CIDR or IP, in the optional `listen.trusted_proxies` field of `gateway.yaml`, and the gateway then trusts the header from them alone.